**I've got a helper function that tags the newest turn with `cache_control` before each Claude API call in my tutoring chat. Is it still worth maintaining?**

Probably not. Your helper implements the multi-turn placement pattern: a breakpoint on the last content block of the most recently appended turn, so each new request reuses the whole earlier conversation as a cached prefix. Automatic prompt caching gives you that same pattern with no marker bookkeeping, which makes it the right default for multi-turn conversations. Set the field once at the top level of the request:

```json
"cache_control": {"type": "ephemeral"}
```

Keep explicit markers if your model or platform lacks automatic caching, if blocks need different TTLs, if several sections change at different rates, if prompts end in unique per-request content, or if one turn appends more than 20 positions.